**How `/legal-response` gets from a template to a decision to escalate**

The legal-response skill, part of the legal plugin in Anthropic's anthropics/knowledge-work-plugins repository, drafts replies to common legal inquiries. Once the inquiry type is known, its instructions to Claude run in this order.

1. **Look for a template.** Claude checks local settings such as `legal.local.md` or a templates directory. With templates configured, it loads the one for the inquiry type and identifies the required variables (recipient name, dates, specific details). With none configured, it tells the user that no template was found, offers to help create one, and provides a reasonable default structure.

2. **Check escalation triggers before generating anything.** An escalation trigger is a characteristic of a situation that means a templated response should not be used. The skill defines universal triggers that cover every category, and separate lists for data subject requests, discovery holds, vendor questions, NDA requests and subpoenas.

3. **Treat subpoenas as a special case.** Responses to subpoenas and legal process always require counsel review, and templates serve only as starting points for them. The skill adds four further triggers in this category: privilege issues, third-party data, cross-border production issues and an unreasonable timeline.

4. **If a trigger is detected, follow five steps.**
   - *Stop*: generate no templated response.
   - *Alert*: tell the user that an escalation trigger was found.
   - *Explain*: describe which trigger it was and why it matters.
   - *Recommend*: suggest the appropriate path, whether senior counsel, outside counsel or a specific team member.
   - *Offer*: provide a draft clearly marked "DRAFT - FOR COUNSEL REVIEW ONLY" in place of a final response.